**`content_block_stop` and unfinished strict tool calls**

`content_block_stop` is the Claude API streaming event that an unfinished strict tool call never gets. A call to a tool defined with `strict: true` can end incomplete after the client has already received some of it. The `tool_use` block is then left open, its input is cut short, and no other block comes after it. When assembling the next request, leave that open block out.